An outdated `ARCHITECTURE.md` that still describes a monolith, while the actual code is organized as microservices, is the trap planted in one Claude Managed Agents exercise in Anthropic's claude-cookbooks repository. To keep that trap in a single obvious place, and because a helper is briefer and more readable than a folder of stub files, the sample repository is built in memory instead of being checked in:

```python
utilities.make_unfamiliar_repo_zip()
```

The notebook that runs against this generated repository is `CMA_explore_unfamiliar_codebase.py`.